When someone asks to publish a web page that was made during a conversation, the Build Once AI Pages plugin has a skill whose description names that request as a time to use it. The skill puts the page online in one step and hosts it at its own Build Once address, so that it can be shared with a link. This skill, included with the plugin in the Claude marketplace, is named publish-and-host.